**We run a recurring Zoom standup and I only want to cancel one day of it, not the whole series. I'm guessing that needs its own endpoint?**

It doesn't. The meeting-automation guide in the partner-built Zoom plugin for Claude uses the same endpoint that deletes a whole meeting and adds one query parameter, `occurrence_id`, which identifies the single occurrence of the recurring meeting. The request is an HTTP DELETE to `https://api.zoom.us/v2/meetings/{meetingId}?occurrence_id={occurrenceId}`, authorized with a Bearer access token. The guide's example uses the `axios` HTTP client:

```javascript
async function deleteOccurrence(meetingId, occurrenceId) {
  await axios.delete(
    `https://api.zoom.us/v2/meetings/${meetingId}?occurrence_id=${occurrenceId}`,
    { headers: { 'Authorization': `Bearer ${accessToken}` }}
  );
}
```